Rafael leads sales at a staffing agency where each large client has its own channel. His needs go beyond one client: a weekly overview of the pipeline, a list of stalled deals and preparation before calls. He is unsure where such requests belong.

They can go to Claude Tag in the team's sales channel, which has the same customer relationship management (CRM) connection as the account channels. Claude Tag is Claude added to a channel as @Claude. From the sales channel, Rafael can request three things. The first is a pipeline digest on a schedule, which runs as a routine, meaning a scheduled job. The second is a query for stuck deals by stage and time at that stage. The third is a brief before a call.